**The time-away prompt for Claude Tag**

The time-away prompt is a Slack message you post in your own Claude Tag channel, the one set up for you and Claude alone. It opens with `@Claude`, names who is covering, describes where each piece of work stands, and closes with instructions for your absence:

```text
@Claude I'm out next week and Marta is covering. Where things stand: the billing migration is waiting on legal, the dashboard rebuild is paused until the design review closes, and the onboarding runbook is pinned in this channel. Leave the pricing config alone until I'm back. While I'm out, when anyone asks here, answer from this message and the channel's history. Pause this channel's scheduled posts until I say I'm back.
```

Pin the message before you leave.